`bash_code_execution` and `text_editor_code_execution` are the two sub-tools of the Claude API's code execution tool. The first runs shell commands. The second views, creates, and edits files, which includes writing code. Claude gains access to both automatically once your request provides the code execution tool:

```json
{"type": "code_execution_20250825", "name": "code_execution"}
```